Connecting a work Gmail account to a personal Claude account takes company information beyond the organization's controls, and nothing in the connector domain restriction stops it while that restriction is off. After a Claude Enterprise organization turns it on, an employee whose work address is on a verified domain can make a new Gmail connection for that address only from their work Claude account, which keeps the information inside the organization's controls. The toggle responsible is "Restrict verified-domain connectors to your enterprise."